# Logging spec: recording fallback credit outcomes

This spec covers the log line that a custom refusal-retry service writes after each retry on the Claude Messages API. The service uses fallback credit, a beta on select models. A refused request returns a token in `stop_details`, and a retry on another model that carries it pays the cache-read price for content that the first model read from its prompt cache. Only hand-written retries need this work. The `fallback-credit-2026-07-01` beta header goes on the original request and on the retry, and the retry adds the refusal's `fallback_credit_token`.

## Fields to record

All three come from the retry's `usage` object:

| Log field | Taken from |
| --- | --- |
| `credit_status` | `fallback_credit.status.type` |
| `cache_writes` | `cache_creation_input_tokens` |
| `cache_reads` | `cache_read_input_tokens` |

Count a retry as credited when `credit_status` equals `redeemed`. In that case the credited tokens have left the cache-write counter and appear in the cache-read counter.

## Fixture

This Python snippet parses a redeemed `usage` object as plain JSON data:

```python
usage = {
    "input_tokens": 32,
    "cache_creation_input_tokens": 0,
    "cache_read_input_tokens": 100000,
    "output_tokens": 264,
    "fallback_credit": {"status": {"type": "redeemed"}},
}

status = (usage.get("fallback_credit") or {}).get("status") or {}
record = {
    "credit_status": status.get("type"),
    "cache_writes": usage["cache_creation_input_tokens"],
    "cache_reads": usage["cache_read_input_tokens"],
}
```

The resulting record shows `redeemed`, 0 writes and 100,000 reads.

## Reporting rule

Do not report the whole retry as discounted. The credit reaches only what was read from the cache, so the 32 input tokens and 264 output tokens in the fixture are billed as usual, and so is the refusal. A savings report also needs the read price of the specific fallback model, because that price varies from one model to another.